# Troubleshooting Claude Desktop: launch crashes, unreachable files and missing logs

**The app crashes or renders badly at launch.** A GPU driver may be the cause. Claude Desktop v2.110.0 (2026-09-15) added a `chromiumFlags` setting in `claude_desktop_config.json` for GPU-related switches such as `--disable-gpu`. The switches are applied before graphics start up, which makes them useful for problems that happen on launch. The setting also covers Microsoft Store installs, where command-line flags cannot be passed.

**An error screen appears after several crashes or failed starts.** Read it before doing anything else. The same release changed this screen to say what happened and to offer a Restart Claude button. It also changed crash recovery to wait progressively longer between retries instead of retrying immediately, so a pause between attempts is expected.

**Cowork cannot reach your files on a Windows PC.** A notice dated 2026-09-14 reported that Microsoft had released a Windows update that fixed this issue. Install the latest Windows update and restart the PC. No Claude Desktop update is needed. The fix has a different number for each Windows version:

| Windows version | Update |
|---|---|
| Windows 11 24H2 and 25H2 | KB5129195 |
| Windows 11 23H2 | KB5129242 |
| Windows 10 21H2 and 22H2 | KB5129236 |

**The Cowork workspace logs are not where you expected on macOS.** This entry applies to third-party (3P) deployments. Version 2.110.0 changed the Cowork workspace's log files and other native log files to be written to `~/Library/Logs/Claude-3p`, alongside the rest of the deployment's logs. Earlier versions wrote them to `~/Library/Logs/Claude`.